**Chat UI needs text to appear live, so hand-roll the agent loop?**

*I'm building a travel assistant with a few custom tools on the Claude API. Users should see replies arrive progressively. I figured the SDK's automatic tool loop only gives complete messages.*

That assumption is off: the Claude SDK tool runner (beta) supports streaming. Wanting streamed responses is no reason to write a manual agentic loop, so let the runner keep calling the API, executing your tools and returning their results to Claude.

The needs that do point to a manual loop are different ones: human-in-the-loop approval, custom logging, conditional execution, and async tools. Language matters too. The runner exists in Python, TypeScript, Java, Go, Ruby, PHP and C#, while Rust uses the manual loop.